**Making a tangle of dots readable**

A history teacher plots the graph Claude extracted from his course readings and gets identical grey circles. He cannot tell which topics hold the material together or whether places and objects were picked up at all.

The Claude Cookbook knowledge graph guide draws its NetworkX graph `G` in Python with two visual signals. Node size scales with degree, the number of edges a node has, so the hubs that tie the corpus together stand out. Color encodes entity type:

```python
COLOR = {"PERSON": "#4e79a7", "ORGANIZATION": "#f28e2c", "LOCATION": "#76b7b2",
         "EVENT": "#e15759", "ARTIFACT": "#af7aa1"}
pos = nx.spring_layout(G, k=1.5, seed=42)
node_colors = [COLOR[G.nodes[n]["type"]] for n in G.nodes]
node_sizes = [300 + 200 * G.degree(n) for n in G.nodes]
nx.draw_networkx_nodes(G, pos, node_color=node_colors, node_size=node_sizes, alpha=0.9)
```

A graph that is mostly one color points to a narrow corpus. A good mix means the extractor is finding the full cast of people, places and things.